A user of Claude on the web in a browser other than Chrome, or of Claude Desktop with the built-in browser turned off, does not get a Google file displayed beside the chat. The fallback is on the file card, which Claude shows for every Google Docs, Sheets, or Slides file it creates or edits: "Open in Google" launches the file in the regular browser. In Chrome, or on Desktop with the built-in browser on, selecting that card brings up the live-editing pane.